An application that runs Claude Opus 4.1, 4.5 or 4.6 on Claude Models on Google Cloud (Google managed) should check which endpoint it calls before adopting Claude Opus 5.6. If the endpoint is regional, a new model ID alone won't reach the model, since Claude Opus 5.6 isn't served there. The endpoints to use for `claude-opus-5-6` are the global endpoint or a multi-region one.